An online jeweler's release job bundles everything as `gift-finder.tar.gz`, the format its servers have always used. The first attempt to publish that bundle as a Claude plugin is refused.

Uploads to the Claude Enterprise Plugins API, for a new plugin or a new version, come in two forms: a set of individual files, or one archive. The archive has to be a ZIP file whose name ends in `.zip` or `.plugin`, compressed with DEFLATE or STORE, with no encryption and no symbolic links. Wrapping the contents in one top-level folder is permitted. The job should therefore emit `gift-finder.zip` or send the files individually.

What goes inside matters too. No file in the upload may have a name ending in `.zip`, so any nested bundle must be unpacked or removed first. Packaged MCP servers with `.mcpb` or `.dxt` extensions can stay as they are.